# Code review: packaging a Claude Code plugin

A pull request updates a team's Claude Code plugin. In the manifest excerpts below, `...` stands for the plugin's existing values.

```
{
  "themes": ...,
  "monitors": ...
}
```

**Comment 1, manifest layout.** Claude Code 2.1.129 (May 6, 2026) changed where these two keys belong. `themes` and `monitors` should be declared under `"experimental"`. In that release the top-level form kept working, but `claude plugin validate` warned about it. Please move them:

```
{
  "experimental": {
    "themes": ...,
    "monitors": ...
  }
}
```

**Comment 2, MCP server name.** The setup notes ask users to name the team's MCP server `workspace`. Version 2.1.128 (May 4, 2026) reserved that server name, and an existing server called `workspace` is skipped with a warning. Pick another name, such as `team-files`.

**Comment 3, test instructions.** The notes tell testers to unzip the archive before loading it. That step became unnecessary in 2.1.128, when `--plugin-dir` started accepting `.zip` plugin archives as well as directories:

```bash
claude --plugin-dir ./team-plugin.zip
```

If the build publishes the archive at a URL, testers on 2.1.129 or later can skip the manual download too. That release added `--plugin-url <url>`, which fetches a plugin `.zip` from a URL:

```bash
claude --plugin-url https://example.com/team-plugin.zip
```

State in the notes that `--plugin-url` fetches the plugin for the current session, so nobody mistakes it for a lasting install.

**Verdict:** changes requested for comments 1 and 2. Comment 3 simplifies testing.